**Weird one: a brand-new workflow run's first status event was `workflow_run.status_idle`. Did I drop an event?**

Probably not, if the session was at its budget. When a Claude Managed Agents session (beta) reaches its budget, every open dynamic workflow run pauses but stays open, and each run that wasn't already idle gets a `workflow_run.status_idle`. A model request already in flight can start a new run during that pause, and such a run might get `workflow_run.status_idle` first, with no `status_running` ahead of it.

Your event handling should also accept repeats. A single run can pause and resume more than once, and its `status_running` and `workflow_run.status_idle` events alternate as it does.